Whenever the Claude agent of a brewery's stock-planning tool starts a job, the team chat receives a message with a bare ID. Teammates would rather have a link to click. The company's API key belongs to a separate workspace, not the Default one.

Each Claude Managed Agents session has a trace URL built from its ID. In the PHP SDK the ID is `$session->id`, on the object returned by `$client->beta->sessions->create()`:

```php
echo "Trace: https://platform.claude.com/workspaces/default/agents/sessions/{$session->id}\n";
```

The `default` segment fits only an API key in the Default workspace. For any other key, including the brewery's, the workspace ID takes its place. With that ID held in a variable of the application's own, `$workspaceId`, the line becomes:

```php
echo "Trace: https://platform.claude.com/workspaces/{$workspaceId}/agents/sessions/{$session->id}\n";
```